**Claude's policy check on credit ratios**

Claude, given an underwriting workbook and data from the S&P Global connector, can test a borrower's ratios against policy thresholds. An example brief for Acme Manufacturing's $25M revolver renewal covered debt service coverage (DSCR) at 1.42x, funded debt / EBITDA at 3.1x, current ratio at 1.35x, and fixed charge coverage at 1.18x, which failed a 1.20x minimum. Claude also shows what moved since the last review, such as DSCR falling from 1.68x, and identifies model assumptions that don't match the statements or the borrower's own guidance.